**Checking what employees add before it gets used**

At an architecture firm, staff have begun creating their own skills for Claude and uploading ones that colleagues pass around. The systems administrator reviews them by hand when someone remembers to send one over, which is usually after it has been used. The firm runs Claude Desktop as a third-party (3P) deployment on its own provider setup.

The setting for this is `skillScanningEnabled`, which Claude Desktop v4.4212.0 (2026-10-29) added for 3P deployments as a beta. It runs a security scan on each skill that a user creates or uploads, before the skill can be used. Skills that fail the security scan are blocked. The administrator turns on `skillScanningEnabled`, notes that it is a beta setting, and tells staff that a newly created or uploaded skill is scanned first and is blocked if it fails.